HTTP 400 keeps appearing in the logs of a grant-writing assistant, always when the app tries to tell its agent to wrap up while an approval dialog is still open. The app retries, and the retry fails the same way.

Claude Managed Agents (beta) has a state for this moment. The session is `idle` with `requires_action`: no thread is working, and one is waiting on the client, for example for a tool confirmation or a custom tool result. In that state a `user.message` returns 400, so resending changes nothing.

Order solves it. Answer the waiting calls first, by resolving the confirmation or returning the custom tool's result, and send the message afterward. This applies equally to a message asking the agent to stop or continue its workflow runs. One exception exists: with async tools, the message is usually accepted.